Will Claude answer differently when part of the prompt is read from a cache? It will not: output tokens are generated the same way with or without a cache, and the response matches the uncached one. A developer who wants lower cost and latency on repeated prompt prefixes can turn on prompt caching, through `cache_control` in the Messages API, without giving up anything in the generated output.